An Outreach prospect, account, opportunity or user can be looked up from Claude in three ways: by ID, by name, or by external ID. An account whose ID is known is retrieved with `account_get_by_id`, an opportunity known by name is found with `opportunity_search_by_name`, and a user with an external ID is found with `user_search_by_ext_id`. For prospects, the three routes are `prospect_get_by_id`, `prospect_search_by_name` and `prospect_search_by_ext_id`. Four record types with three lookups each make twelve tools, all part of the Outreach plugin in the Claude marketplace.